**Q: I've handled client security reporting for years, and the quarterly write-ups take a lot of my time. A colleague told me Claude's Guardz plugin can help draft those from current findings. Is that right?**

Your colleague is right, according to the plugin's listing in the Claude marketplace. The listing says that the Guardz plugin, which brings clients' Guardz security data into Claude, helps you draft three kinds of document using live Guardz findings: client updates, incident recaps and quarterly business reviews. It also describes two analytical uses, which are identifying which clients need attention and spotting recurring security risks.